To react to edits of one kind of Claude Code configuration file only, start from the file and pick its source name. An edit to `~/.claude/settings.json` is `user_settings`, one to `.claude/settings.json` is `project_settings`, and one to `.claude/settings.local.json` is `local_settings`. `managed-settings.json` and files in `managed-settings.d/` fall under `policy_settings`. Markdown files in the user or project `.claude/skills/`, `.claude/commands/`, and `.claude/agents/` folders all count as `skills`. These names are the values for the `matcher` of a `ConfigChange` hook, the event for configuration files that change mid-session.